The rfq-to-quote skill, which runs the quoting chain in the Claude for Manufacturing plugin, has rules for information that arrives mid-chain. A revised RFQ supersedes the original, and the chain resumes against the revision instead of running a second time. If the customer answers only some of the open questions, the provisional bid/no-bid recommendation is re-scored on what arrived and the unanswered questions stay open. The skill regards partial answers as normal.